The component plan table is what Claude presents in Phase 2 (Component Planning) of Anthropic's create-cowork-plugin skill. It has three columns, Component, Count and Purpose, and it also lists the component types that Claude decided not to create. The skill's example looks like this:

```
| Component | Count | Purpose |
|---|---|---|
| Skills | 3 | Domain knowledge for X, /do-thing, /check-thing |
| Agents | 0 | Not needed |
| Hooks | 1 | Validate writes |
| MCP | 1 | Connect to service Y |
```

Claude must get the user's confirmation or adjustments before proceeding.